**A refusal before the reply starts is free**

Your app sends a request meant for a customer's bill, and the Claude API rejects it before Claude has started to answer. No one is charged for that request, whether customer or app owner. This rule belongs to linked billing in Claude Platform OAuth, currently in beta, and it covers refusals that come ahead of the reply. Each such refusal should still leave a trace in your logs, made up of the request ID and the complete text of `error.message`.